An engineer adds a helper to the Anthropic Python SDK that loops over a model's fields. It passes on his machine, yet it fails in one part of the test run, the part that uses the older major version of the data-validation library. The CLAUDE.md in the anthropic-sdk-python repository states the rule he missed: code must work under Pydantic v1 as well as v2. The test script checks this, since `./scripts/test` repeats the suite under Pydantic v1 on the oldest supported Python.

For reading fields, the instruction is to use `anthropic._compat.get_model_fields`. Any other difference between Pydantic v1 and v2 is routed through one of two modules, `_compat.py` or `_models.py`. His fix is to replace the direct field access with the `_compat` function.